To get a downloadable postmortem out of the incident agent in the on-call dashboard, two things have to be added: a skill for the report and code for the download. In Anthropic's "Ship Your First Managed Agent" workshop, Claude Code adds both when given the prompt `let it write a postmortem PDF`. The new skill is called `postmortem-report` and is the second skill attached. Once the agent has been asked "Write the postmortem PDF.", the chat shows a download button beneath it. This roughly 10-minute step is Part 4, file output, in the anthropics/cwc-workshops repository.